### When server-managed settings disappear mid-session

A Claude Code session that started under server-managed settings skips any locally configured policy executable, because server-delivered policy takes precedence at launch. That can change while the session is open. Once a settings fetch reports the server-managed settings gone, Claude Code immediately runs the executable and applies what it emits for the remainder of the session. A failure at that moment ends the session, showing the message a failed startup run would show. The executable in question is the one configured through `policyHelper`.